`StreamResponse<BetaRawMessageStreamEvent>` is the type that Claude's Java SDK delivers for each turn when you call `streaming()` on a `BetaToolRunner`, the beta helper that runs tools on Claude's behalf. Its `stream()` method exposes the turn's events. Close every `StreamResponse` after use; wrapping it in `try (stream)` does so when the block exits.

```java
AnthropicClient client = AnthropicOkHttpClient.fromEnv();

BetaToolRunner runner = client.beta()
    .messages()
    .toolRunner(MessageCreateParams.builder()
        .model(Model.CLAUDE_OPUS_5_6)
        .maxTokens(1024)
        .addUserMessage("What is 15 + 27?")
        .addTool(calculateSum)
        .build());

for (StreamResponse<BetaRawMessageStreamEvent> stream : runner.streaming()) {
    try (stream) {
        stream.stream().forEach(event -> IO.println("event: " + event));
    }
}
```